In a large enterprise codebase where the code is interdependent, a developer has to understand the context before writing even one line. That view, stated by CTO and co-founder Igor Ostrovsky in an Anthropic case study, shaped what Augment Code built. By his account, the company's system pairs large language models with deep knowledge of an organization's code so that writing, documenting, debugging and maintaining software become more efficient.